The Sana from Workday listing in the Claude marketplace describes how requests made through its connector are governed. Each request, it says, follows four kinds of control that are already configured in Workday: roles, permissions, approval chains and audit controls. By the listing's account, the organization's existing Workday setup therefore applies to every request that a person makes through the connector in Claude.